Mobile data for a trip abroad can be bought as an eSIM plan, and the Claude marketplace lists a plugin from a store that sells such plans. According to its listing, the store offers travel data plans across 190+ countries, which users can browse and buy. That eSIM store is Saily, and its plugin carries the same name.